`commonroom_get_catalog` is the first call that the Common Room plugin's contact-research skill makes when fetching a contact's details: it shows which Contact properties the workspace has. Claude then calls `commonroom_list_objects` with only the `properties` that the user's question needs. One of those properties, `leadScores`, comes with a reporting rule: give the raw score or percentile, never a label.